Already submitted a connector request that is still pending? It counts as an open review, and the usual time to ask for another is when none is open. Two more checks apply to the OAuth app in the Claude Console: publish it for review if its status is **Testing**, and open it to other people if only your organization can use it. With **Active** and **Any Claude user** showing, request the connector review that Anthropic performs before enabling **Continue with Claude** for sign-up from your connector (beta).